A language-tutoring startup runs Claude through Claude Models on Google Cloud (Google managed) for one region and Microsoft Foundry (hosted on Anthropic) for another. Students keep a single chat open for months, and the team trims old lessons with a hand-written script that behaves differently in each deployment.

Threshold compaction can replace that script in both places. It has the API summarize older context automatically, partway through an ordinary request, once input tokens reach a set threshold. The feature is in beta through the Messages API on both platforms, and the two share one list of supported models, so the team checks its model choice once.

To switch it on, the requests carry the `compact-2026-01-12` beta header and add a `compact_20260112` edit to `context_management.edits`. The trigger is 150,000 input tokens by default and must be at least 50,000.